A newly built Claude Code plugin still needs two things: proof that it runs correctly inside Claude Code, and documentation good enough for distribution. Anthropic's guided plugin-building workflow gives each need its own phase, with Testing & Verification as Phase 7 and Documentation & Next Steps as Phase 8. The workflow is the `/plugin-dev:create-plugin` command, which belongs to the plugin-dev plugin in the anthropics/claude-plugins-official repository.